**Q: My plan is to restore the self-hosted Claude Managed Agents database first and pull our agents' Files API outputs afterward. Fine?**

Reverse the order. Files API outputs that were written after the backup are lost in a database restore of self-hosted Claude Managed Agents, so they won't be there to fetch once the restore is done.

Work out which outputs you need and download them while the new release is still running. In a rollback, the new release is the upgraded one that you're leaving. If you're restoring without changing releases, it means the release that you run. Either way, finish the downloads before you take the deployment down for the restore.